**We use `sk-ant-admin01-` keys for the Admin API. How far does that key type get us in the Compliance API?**

Only partway. A key of the form `sk-ant-admin01-...` is a Console Admin API key, created on the Admin keys page in the Claude Console at `platform.claude.com/keys/admin-keys`. It is used for the Admin API, and within the Compliance API it reaches two areas: the Activity Feed and Safety Cases. Safety Cases carry a timing condition, because the key must be created while the Safety Cases API is available. For chats, files, projects or sessions through the Compliance API, the key type to use is the Compliance Access Key (`sk-ant-api01-...`), which is created in claude.ai and is available only to organizations in a Claude Enterprise tenant.